**Q: We've decided against a particular connector for our organization, but nobody on the team has actually requested it yet. I assume we have to wait for someone to ask before Anthropic's API will let us block it?**

You don't have to wait. The Set Connector Request Block endpoint in Anthropic's beta organization API blocks one directory connector for the organization whether or not any member asked for that connector. Send a `POST` with the connector's `directory_connector_id` in the path:

```
POST /v1/organizations/connector_request_blocks/{directory_connector_id}
```

This sets a Connector Request Block, the record that blocks that one connector for your organization. Each block covers a single directory connector. If the decision changes later, a `DELETE` on the same path removes the block so members can ask for the connector.